**Someone deleted a Managed Agents session while my client was listening. Will the stream just hang forever?**

No. With Claude Managed Agents (beta), the stream you open with `GET /v1/sessions/{session_id}/events/stream` receives a `session.deleted` event once the session has been deleted. That event terminates any active event stream, and no further events are emitted for that session, so your client has nothing left to wait for.

The object, `BetaManagedAgentsSessionDeletedEvent`, is small. It has `type: "session.deleted"`, a string `id`, and `processed_at`, a date-time string that records when the session was deleted. If you want to log the moment of deletion, read it from `processed_at` and then leave your read loop.